**Got `manifest-fedstart.xml` saved. Exact clicks to deploy Claude for Microsoft 365 (Claude for Government) from the Add-ins page?**

These steps deploy the add-in, which is in early access in Claude for Government:

1. Sign in to the Microsoft 365 admin center for your cloud with an account that can deploy add-ins.
2. In the left pane, select **Show all**, then **Settings > Add-ins**.
3. Select **Deploy Add-in**, then **Next**.
4. Under **Deploy a custom add-in**, select **Upload custom apps**.
5. Choose the option to upload a manifest file from your device, browse to `manifest-fedstart.xml`, and select **Upload**.
6. On the **Configure add-in** page, choose **Everyone**, **Specific users/groups**, or **Just me**.
7. Select **Deploy**.

The deployment can take up to 24 hours to reach every assigned user.